**My laptop slept on the train, and now Claude Desktop says `Can’t reach <host>, and automatic retries have stopped.` Will it reconnect if I just wait?**

The message tells you that Claude Desktop is no longer retrying by itself, so select **Retry**. It can appear in an SSH session after sleep or a network loss.

If **Retry** fails, find out whether `ssh` to the same host also fails outside Desktop. Run it in a terminal on your computer. On Windows, use PowerShell, because Desktop doesn't use the `ssh` in Git Bash or WSL. If the error shows an `ssh` command under **View details**, run that command. Otherwise, build an `ssh -v` command from the values in the connection's settings.